**Without the open-parenthesis trick, how does Claude know to give only a letter?**

*For years I've ended multiple-choice requests with an assistant turn reading `The answer is (`. Claude Haiku 5.5 returns a 400.*

Only Claude 4.5 and earlier models accept that kind of prefill. On Claude Haiku 5.5 (`claude-haiku-5-5`), delete the `assistant` message so the question is the last message:

```python
messages=[
    {
        "role": "user",
        "content": "What is Latin for ant? (A) Apoidea, (B) Rhopalocera, (C) Formicidae",
    },
]
```

Then ask in the system prompt (the request's `system` field) for only the answer's letter. Read the letter from the response's `text` block, which can follow a `thinking` block, and don't join it to the old prefill. Set `max_tokens` high enough for the whole response, and check the text, because the instruction doesn't guarantee how the reply starts.